Engineers weighing a change of track, whether from manager to individual contributor (IC) or the reverse, are offered help in judging whether such a move suits their present situation by a guest lecture listed on Anthropic's claude.com site. Its other stated aim is to show what the job of a senior IC looks like in the AI era. The speaker is Ryan Law of Grab, and the lecture, scheduled for December 17, 2026, is called "Back to Individual Contributor (IC)".